**Opening and reading a Managed Agents event stream in Java**

A Claude Managed Agents session reports its activity as events, which the Anthropic Java SDK delivers over server-sent events (SSE). Managed Agents calls live under `client.beta()`, and the method that opens the stream is `client.beta().sessions().events().streamStreaming(session.id())`. It belongs in the header of a try-with-resources statement, so that the stream is closed when the block exits.

Order matters. A stream carries only the events that happen after it has been opened, so a program that sends its message first can miss the start of the agent's work. The user message is therefore sent from inside the try block:

```java
try (var stream = client.beta().sessions().events().streamStreaming(session.id())) {
    client.beta().sessions().events().send(session.id(), EventSendParams.builder()
        .addEvent(BetaManagedAgentsUserMessageEventParams.builder()
            .addTextContent("Summarize the repo README")
            .build())
        .build());

    for (var event : stream) {
        if (event.isAgentMessage()) {
            event.asAgentMessage().content().forEach(block -> block.text().ifPresent(textBlock -> System.out.print(textBlock.text())));
        }
        // branches for tool use, idle, error and terminated events follow
    }
}
```

The enhanced `for` loop over the stream object depends on the SDK version: it needs release 3.3.0 or a later one.

An agent message holds a list of content blocks. The loop confirms the event's kind with `isAgentMessage()`, obtains the typed event with `asAgentMessage()`, and walks `content()`. On each block, `ifPresent` runs the print only when `text()` holds a text block, whose own `text()` method gives the string.